**Refreshing the srt Windows profile grant**

A refresh of the profile read grant in Anthropic Sandbox Runtime (srt) on Windows (alpha) is what makes new items readable in a directory that was granted child by child. Until the next refresh, an item added to such a directory is not readable to sandboxed commands. The refresh requires the user's running sandbox sessions to be closed first, because the grant is written, refreshed and removed only while no session or command is running.